At month's end, a controller for a group of physical therapy clinics looks at a report full of insurance claims that were sent out long ago and still have not been paid. His staff spend hours chasing insurers one by one, and he wants to know whether a tool exists for this kind of backlog.

The Claude marketplace listing for Substrate Claim Status names three uses that match his problem: following up on aging claims, investigating outstanding A/R (accounts receivable, the money still owed to the clinics), and reducing manual payer follow-up. The fit comes from how the listing describes the plugin working. It checks healthcare claim status from within Claude, with Substrate routing each inquiry to the appropriate payer and returning concise normalized results. To put it to these uses, his team needs a Substrate account.